**Tool definitions only need sending on the first request, correct? And is one round trip enough?**

*My hand-written loop drops `tools` after the opening call and exits after the first result.*

Both habits need changing. In a manual Claude API tool loop, the request that carries your `tool_result` blocks is sent with the same `tools` as the first request.

One pass may also fall short. After you return results, look at the new response's `stop_reason`. If it is `tool_use` again, Claude has made more calls, so repeat the cycle: run each tool, add the response's `content` unchanged as an `assistant` message, add a `user` message with one `tool_result` per `tool_use` block, and send it with the same `tools`. Keep going as long as responses stop with `tool_use`. Any other value is handled according to that stop reason.